**Q: A colleague told me the settings file from the Claude Code HIPAA example reaches into Claude Desktop too, not just the terminal. Is that true?**

Your colleague is right. The file, `settings-hipaa.json` deployed as `managed-settings.json`, governs Claude Code and also local sessions in the Code tab of Claude Desktop. It governs Cowork too, with the qualifier that this is the default behavior. The example's README in the anthropics/claude-code repository points to a separate page, "Check which Claude Code managed settings apply in Cowork," for what the keys change there. For the Code tab and Cowork, the example requires Claude Desktop v2.19675.0 or later.